The `/ship` command in Claude Code lets developers try Anthropic's Claude Ship on their own pull requests. It began rolling out in Claude Code and the desktop app on November 23, 2026. When a change is ready, the developer runs it:

```
/ship
```

Claude then pushes the change, opens the pull request, reviews it, and works on feedback and failing checks to help get it ready to merge. What can merge depends on the developer's permissions and the repository's branch rules.